A business systems lead keeps building tools from written requirements, only to hear from users that the result doesn't match how they actually work. World Wide Technology (WWT) changed the order of steps, as Anthropic's case study describes. Business teams now prototype the tools they need in Claude. IT then takes the prototypes that prove themselves and hardens them into enterprise applications. Greg Schloemann, VP in WWT's AI Transformation Office, said that letting the people who own a process build it first shows IT how the work really runs. The question for IT then becomes how to harden that prototype into something every employee can use. WWT's market scan tool and its new pre-sales application followed this path.